# Decision guide: when work goes beyond one Claude Code conversation

Four Claude Code extensions reach outside the conversation you are typing in. The right one depends on where the work or the information needs to go.

**A side task does not need your full conversation.** Use a subagent, which offloads the work to an isolated context. You or Claude spawn it on demand, it runs its own loop, and it returns a summary. It receives its own system prompt, the full content of any skills named in its `skills:` field, and whatever context the lead agent passes in the prompt. A fork is the exception to the fresh start: Claude Code loads the parent's conversation so far, system prompt and tools instead.

**The job calls for many subagents.** Use a dynamic workflow. Claude writes a script, that single script runs many subagents, and one result comes back.

**Another of your sessions needs to hear something.** Use cross-session messaging, which lets Claude pass a message from one of your sessions to another.

**The data or tool lives in an outside system.** Use MCP, the extension that links Claude to external services and tools. Tool names and server instructions from connected MCP servers load at session start, while full JSON schemas are deferred until Claude needs a specific tool.

| Where the work or information goes | Feature |
| - | - |
| A separate context that reports back with a summary | Subagent |
| Many subagents under one script | Dynamic workflow |
| Another session of yours | Cross-session messaging |
| An external service | MCP |